**Q: We standardized on broker sign-in for Claude Desktop on 3P with Microsoft Foundry, but one machine can't meet the broker requirements. Do we have to change the flow for everyone?**

No, change it for that machine alone. Set `inferenceFoundryAuthFlow` to `browser` instead of `broker` on that device, and the user signs in to Entra ID through the system browser instead of the OS identity broker (Web Account Manager on Windows, Company Portal on macOS). The browser flow needs `http://127.0.0.1/callback` registered under **Mobile and desktop applications** on the app registration, so add it if it is missing. The broker flow does not work on Linux.